`event.stop_reason?.type !== 'requires_action'` is half of the exit test for a drain loop, the client code that consumes a Claude Managed Agents (beta) event stream. The full test stays the same when the session runs an outcome (a rubric-graded goal):

```
event.type === 'session.status_idle' && event.stop_reason?.type !== 'requires_action'
```

The loop should not break on `span.outcome_evaluation_end` alone. That event fires when the grader finishes one iteration, and when its result is `needs_revision` the agent begins another iteration and the session keeps running.